**When a Cowork task needs a website**

Pulling numbers from a dashboard and filling in a form are both jobs that need a website. Claude handles such jobs in Cowork through four kinds of action: navigating, reading, clicking and typing. These take place in a browser that appears in the side panel once the task calls for a site. That side-panel browser is Cowork's built-in browser, which Anthropic announced in its changelog.